To confirm that a Node/TypeScript MCP project is really on SDK v2, look at its imports and dependencies. No file should import from `zod/v3` or from any `@modelcontextprotocol/sdk/...` path. In `package.json`, `zod` should be `^4.2.0` or newer, and the v1 `@modelcontextprotocol/sdk` should be absent. According to the project checklist in the mcp-builder skill of anthropics/skills, the MCP dependency that belongs there is `@modelcontextprotocol/server`, which the guide installs with:

```bash
npm install @modelcontextprotocol/server zod
```